The content-creation skill in Anthropic's marketing plugin, found in the knowledge-work-plugins GitHub repository, includes link counts in its on-page SEO checklist. It recommends 2-3 internal links, which point to related content on the writer's own site, and 1-2 external links, which point to authoritative sources. These two items close a checklist that also covers the title tag, meta description, URL slug, headings and image alt text.